A contractor has just joined an agency that maintains websites for several clients. He has been given access to the agency's session-recording account but has no idea which organizations and projects sit inside it, and he also has a vague question about how users are getting on generally.

With the LogRocket plugin for Claude Code, two tools answer the first part. `list_organizations` and `list_projects` are for discovering the user's LogRocket resources, so they show him what his account contains. His loose question belongs to a third tool, `use_logrocket`, which handles broad natural language queries. He works by asking Claude about his LogRocket data in plain language, starting with what organizations and projects exist and then moving to the wider question.